The worker-classification skill in Anthropic's employment-legal plugin devotes one intake group, "Control", to who will direct a proposed worker. It has Claude ask who sets the worker's hours and schedule, the worker or the company, and where the work will happen: the company's office, the worker's location, or either. It also has Claude ask whether the company will direct how the work is done, meaning methods, process and sequence, or only what the end result should be. The last question is whether the worker will supervise any of the company's employees.